A user of Anthropic's bio-research plugin who meets a label such as `~~chemical database` or `~~literature database` and does not recognize it should open CONNECTORS.md. The same file is the place to look when checking which tools are connected. Labels with the `~~` prefix are placeholders, and the plugin's `start` skill uses them for most of the tools it mentions while pointing readers to that file.